**Shape of a `tool_result` reply to a programmatic call**

`tool_result` is the block a client uses to answer a call made by Claude's code in programmatic tool calling on the Claude API (code execution tool `code_execution_20260120` or later). It sits in a user message that may hold only blocks of this type. With the Python SDK:

```python
{"role": "user", "content": [{
    "type": "tool_result",
    "tool_use_id": "toolu_def456",
    "content": '[{"customer_id": "C1", "revenue": 45000}, ...]',
}]}
```

`tool_use_id` repeats the `id` of the programmatic `tool_use` block being answered. `content` carries the result as a string, which in this example is JSON text.